**Q: Writing a reusable Terraform module around Anthropic resources. The root already declares the provider, so the module can leave that out, right?**

**A:** No. With the Anthropic Terraform provider (in beta), each module that uses it needs its own `required_providers` entry. Without one, `terraform init` looks for `hashicorp/anthropic` rather than the official `anthropics/anthropic`, and it stops. Put this in the reusable module:

```hcl
terraform {
  required_providers {
    anthropic = {
      source = "anthropics/anthropic"
    }
  }
}
```

Leave `version` out of the module's entry. The version constraint, such as `version = "~> 0.3.0"` updated to the newest minor version on the Terraform Registry, belongs in the root module. The `source` is repeated everywhere, and the `version` is written once.